Anyone who has a copy of a released app can pull an API key out of it, and the requests made with that key are billed to the developer's account. A release build that uses Claude for Foundation Models (beta, Swift) should therefore authenticate through App Attest or through a proxy on your own back end. Passing a key directly remains useful while developing. For that stage, supply a Developer API key scoped to a single workspace with `auth: .apiKey("YOUR_API_KEY")`, and replace it before the app ships.